# Post-incident review: a first call to Claude Models on Google Cloud (Anthropic managed) is refused

**Scenario.** In this illustrative review, a service account's first call to Claude Models on Google Cloud (Anthropic managed) returned a permission error. A permission error on a first call points to two checks: whether the API service is enabled on the project being called, and whether the caller has a suitable role there.

**Check 1: the service.** The engineer listed the project's enabled services:

```bash
gcloud services list --enabled --project=my-project-id
```

`claude.googleapis.com` was absent. That service serves the API and defines its IAM permissions, and calls fail on any project that lacks it. The engineer ran the one-time command that enables it along with the required Marketplace service, using the real project ID in place of `my-project-id`:

```bash
gcloud services enable claude.googleapis.com \
  anthropic-managed-claude.cloudpartnerservices.goog \
  --project=my-project-id
```

Both names then appeared in the list. The same change was available under **APIs & Services**.

**Check 2: the role.** A caller needs `roles/claude.user` or `roles/claude.admin` on the project. The service account had neither, so the engineer granted one:

```bash
gcloud projects add-iam-policy-binding my-project-id \
  --member="serviceAccount:my-app@my-project-id.iam.gserviceaccount.com" \
  --role="roles/claude.user"
```

**Two delays that looked like failures.** An immediate retry was still refused, because a new grant or a newly enabled service can take a moment to apply. A later retry succeeded. The Usage page in the Claude Console was still empty at that point, which is consistent with usage data taking a few minutes to appear.

**Action item.** Run both checks before the first call from each project.